**AWS is AWS, so I figured the Bedrock model list for background compaction applies to Claude Platform on AWS as well. Safe assumption?**

It isn't. Claude Platform on AWS has its own list for background compaction, the Messages API beta (`compact-2026-09-04`) that writes a summary while the conversation continues. Fourteen models are on it: Claude Fable 5.2, 5.1 and 5; Claude Opus 5.6, 5.5, 5, 4.8, 4.7 and 4.6; Claude Sonnet 5.6, 5.5, 5 and 4.6; and Claude Haiku 5.5.

The gap most likely to surprise you is the Mythos family. No Claude Mythos model is listed on Claude Platform on AWS for this feature, whereas both Amazon Bedrock and Amazon Bedrock (bedrock-runtime) include Claude Mythos 5.1.